Rafael fixed a bug in how the Anthropic SDK for TypeScript assembles an outgoing request. The existing suite passed before his fix and passes after it, so he can't tell whether anything actually guards the change.

The testing rules in the `CLAUDE.md` of anthropics/anthropic-sdk-typescript say that a behavior change comes with a test that fails before the change and passes after. The test goes through the public API with HTTP mocked. Since Rafael's code shapes a request, he asserts on the wire request, meaning what is really sent: method, path, headers, and body.

The guide also says why the generated tests wouldn't have caught his bug. The generated tests for API methods only check shapes against the mock server. A behavior test for hand-written code therefore goes in a hand-written file, and that is where Rafael puts his new one.